Zoom's regional base URLs for the REST API follow the pattern `https://api-<region>.zoom.us/v2`. The `build-zoom-rest-api-app` skill in the partner-built Zoom plugin (anthropics/knowledge-work-plugins) lists eight of them: `api-au` for Australia, `api-ca` for Canada, `api-eu` for the European Union, `api-in` for India, `api-sa` for Saudi Arabia, `api-sg` for Singapore, `api-uk` for the United Kingdom and `api-us` for the United States. The global default, `https://api.zoom.us/v2`, has no region suffix.